**I suspect two users' chats got mixed, but the diagnosis says `system_and_tools_changed`, not anything about a wrong conversation. Does that rule it out?**

It doesn't, if the conversation is short. Preserved thinking on the Claude API ties each `thinking` block to the conversation that produced it. Replaying a block from another conversation has its own pattern, `foreign_prefix` with kind `unrelated`, but that is reported on long conversations. A short one reports an ordinary `system_and_tools_changed` with kind `multiple` instead.

Diffing consecutive requests won't locate an edit, because the block belongs to a different conversation. Inspect how session keys are built and how any multiplexed store (one store serving many sessions) looks up history, then fix the session keying.